`gcloud auth application-default print-access-token` prints the Google access token that authenticates a curl call to the beta Create User Profile endpoint on Google Cloud (Anthropic managed). The shell substitutes the token into the `Authorization` header as a bearer credential. No Anthropic API key appears in the request.

```bash
curl https://claude.googleapis.com/v1/projects/$ANTHROPIC_GOOGLE_CLOUD_PROJECT/locations/global/claudeOrganization/invoke/v1/user_profiles \
    -H 'Content-Type: application/json' \
    -H 'anthropic-version: 2026-10-21' \
    -H "Authorization: Bearer $(gcloud auth application-default print-access-token)" \
    -d '{"metadata": {}, "name": "Example User"}'
```